Archive Tunnel is a beta endpoint of the Claude Admin API that archives one MCP tunnel, an object with an Anthropic-assigned hostname through which matching MCP server URLs are routed. The request is:

```
POST /v1/organizations/tunnels/{tunnel_id}/archive
```

The `tunnel_id` path parameter is a string holding the ID of the tunnel to archive, such as `tnl_01Hx9Kp2RtQvMn3sWbYdLcF8`. Two warnings apply. The endpoint is deprecated, having been superseded by `/v1/tunnels` on the Claude API, and an archival cannot be reversed once it has been performed.